A website can see two different kinds of traffic connected to Anthropic. One kind comes from crawlers and fetchers, which Anthropic calls robots; ClaudeBot, Claude-User, and Claude-SearchBot belong to this group. The other comes from a browser hosted by Anthropic that some Claude products use to finish tasks at a user's direction. That second kind is agentic browser use, and it falls outside the robot category.